`allowManagedMcpServersOnly` and `managedMcpServers` are both managed-only Claude Code keys for MCP servers, with different jobs. When `allowManagedMcpServersOnly` is `true`, Claude Code respects only the `allowedMcpServers` from managed settings. `managedMcpServers`, which requires Claude Code v2.1.259 or later, gives every user remote MCP servers alongside their own and doesn't lock anything down. Neither key has an effect in user or project settings files.

```json
{
  "allowManagedMcpServersOnly": true
}
```